Scheduled deployments are how Claude Managed Agents (beta) handles recurring agent work. A deployment pairs an agent with a cron schedule, and the agent then starts its own sessions autonomously, finishing tasks on a predictable cadence without anyone opening each session by hand. A weekly compliance scan is a typical fit. The feature has a ceiling of 1,000 scheduled deployments for each organization, and an organization that needs a higher number should contact Anthropic support.